**Can I hand over the whole `work` object?**

*In my Python loop over the Claude Managed Agents work poller, I figured I'd write `handle_item(work)` and be done. Is that how a self-hosted drain is written?*

Unpack it into keyword arguments instead. A drain loop supplies five and awaits the call:

```python
async for work in client.beta.environments.work.poller(
    environment_id=environment_id,
    environment_key=environment_key,
    block_ms=None,
    reclaim_older_than_ms=2000,
    drain=True,
    auto_stop=False,
):
    await client.beta.environments.work.worker(workdir="/workspace").handle_item(
        work_id=work.id,
        environment_id=environment_id,
        session_id=work.data.id,
        environment_key=environment_key,
        work_secret=work.secret,
    )
```

Three values come from the claimed item: `work.id`, the nested `work.data.id` for the session, and `work.secret`. The other two, `environment_id` and `environment_key`, are your own configuration. Leaving out `work_secret` makes sessions with memory stores fail at claim time.